**Q:** Can't find the toggle for scanning custom Skills on our Claude Enterprise plan. Where is it, and what happens when I flip it?

**A:** The setting is named **Plugin security scanning**. In claude.ai, open **Organization settings** and go to the **Policy settings** page. It lets Claude Enterprise organizations turn on automated security scanning for custom Skills in claude.ai and Claude Cowork. From then on, scanning applies to Skills that members upload or edit in claude.ai or Cowork. It doesn't apply to Skills that were already in your organization when you turned it on. Skills uploaded through the Claude API aren't scanned either, and organizations with certain data handling configurations are excluded.